**`update_existing` output behavior for dreams**

`update_existing` is a `type` for `output_behavior` in `POST /v1/dreams`, the Claude API's beta endpoint that starts a dream (a job that reorganizes a memory store from past sessions). It makes the dream write into the input memory store instead of a new one. Its `memory_store_id` must be the store named in the `memory_store` entry of `inputs`. The request returns 403 if the credential isn't allowed to write memory stores, and 409 while another `update_existing` dream on the same store hasn't fully stopped.

```json
"output_behavior": {"type": "update_existing", "memory_store_id": "memstore_..."}
```